The container that runs a furniture retailer's shopping assistant already has an API key in its environment. A Python developer reuses that image for a one-off job that connects the retailer's Google Cloud bucket to Claude, adds an admin token, and assumes the token is what gets sent.

It isn't. The job sets up customer-owned storage for Enterprise Frontier Safeguards (EFS), in beta on Claude Platform, which keeps a workspace's Sealed Safety Data in the retailer's own bucket. Its Admin API requests need an access token with the `org:admin` scope, from an account with the admin role. With both variables set, the Anthropic Python SDK sends the API key. The job's environment should look like this:

```bash
export ANTHROPIC_AUTH_TOKEN="<org:admin access token>"
unset ANTHROPIC_API_KEY
```

The TypeScript, C#, Go, Java, PHP, Ruby, and Rust SDKs choose the same way. After a 401, replace the short-lived token.